For a Python program that wants Claude Opus 5.6 conversations summarized automatically once they grow to a token threshold, the request needs a beta flag, an edit and room for the summary:

```python
response = client.beta.messages.create(
    betas=["compact-2026-01-12"],
    model="claude-opus-5-6",
    max_tokens=16000,
    messages=messages,
    context_management={"edits": [{"type": "compact_20260112"}]},
)
```

Here `client` is an `anthropic.Anthropic()` instance and `messages` is the conversation so far. The feature being enabled is threshold compaction (beta) in the Claude Messages API, reached through `client.beta.messages.create`.